**Where to find guidance on writing a Claude Code plugin agent**

A developer who asks to "create an agent" or "write a subagent" for a Claude Code plugin, or who asks about "agent frontmatter", "agent tools" or "agent colors", is making the kind of request that one skill in Anthropic's plugin-dev toolkit is meant to trigger on. That skill explains how an agent is structured, how its system prompt is written, what conditions trigger it and which best practices apply. It is called `agent-development`, carries version 0.1.0, and lives in the anthropics/claude-plugins-official repository on GitHub.